**Q: I've stopped the stack for a compromised MCP tunnel (Claude Enterprise). Could any leftovers still run or come back before I delete the credentials?**

They can, so handle them before the deletion. What to do depends on your deployment tool:

- **Docker Compose:** Remove the daily renewal, unless you reuse the deployment directory.
- **Argo CD:** Delete the Application if you don't reuse it, because automated sync brings the Deployment back.
- **`kubectl apply`:** Delete the resources in this install's manifests from the cluster.

One condition affects the reuse question. If the tunnel's banner said "This is a beta tunnel," you don't reuse its Helm values or Docker Compose directory. On Docker Compose, that means the daily renewal gets removed.